The ap-processor skill, part of Anthropic's Small Business plugin, includes a one-time inbox setup step. If the business owner has no AP (accounts payable) label in their mail, the skill tells Claude to offer to create one and to give the owner a forwarding address to use with vendors. According to the skill, that single change "removes most of the manual work permanently."